# Troubleshooting: Claude Code won't use the model you picked

Two different limits can keep a model out of reach in Claude Code: your subscription plan and your organization's restrictions. The message tells you which one applies.

## Your plan doesn't include the model

```text
Claude Opus is not available with the Claude Pro plan. If you have updated your subscription plan recently, run /logout and /login for the plan to take effect.
```

The active subscription doesn't cover the selected model. Run `/model` and choose one the plan includes; claude.com/pricing shows which models come with each plan.

If you upgraded recently, the session may still hold the old plan, because the stored login token reflects your plan at the moment you signed in. An upgrade on claude.ai reaches an existing session only after `/logout` and then `/login`. Sessions that the Claude Desktop app runs say `sign out and sign in again` in place of those commands.

## Your organization restricts the model

```text
Model "claude-opus-4-8" is restricted by your organization's settings. Using claude-sonnet-4-6 instead.
```

Either an admin disabled the model in the claude.ai admin console, or managed settings (configuration your organization controls) exclude it through an `availableModels` allowlist or a `deniedModels` list. The session uses the replacement model that the notice names.

Typing `/model <name>` for a restricted model is rejected, and the session keeps its current model. The wording shows where the block comes from:

| Blocked by | Rejection |
| :- | :- |
| Admin console | `Model '<name>' is restricted by your organization's settings. Run /model to choose a different model.` |
| Managed settings | `Model '<name>' is not available. Your organization restricts model selection.` |

Open the picker with `/model`, which hides restricted models. For access to a restricted one, ask your organization admin to enable it.